**The error message of an MCP tool**

An MCP tool's error message is the text that an MCP (Model Context Protocol) server sends to Claude when one of the server's tools fails. Claude has no view of the code that the tool runs, so this message is the only clue Claude has about the cause of the failure. On a meeting-room booking server, for instance, when the `book_room` tool fails, everything Claude can learn about the problem comes from the words that the server sends back.